Ritholtz supplied one of the quotes in Anthropic's announcement of Claude for Financial Advisors, a suite of connectors and skills for advisory work. The quote opens, "Nobody at Ritholtz is going to be replaced by a chatbot." It describes the math of the advice business as "hours, not headcount" and says the product can move busy work forward across systems the firm already uses, with the advisor staying in the loop on anything that reaches the client.